A score of 1.00 with the plugin and 0.33 without: one evaluation case receives this pair of results in an example terminal session on the claude.com changelog. The example shows the same case measured under both conditions, plugin present and plugin absent. The command running in that terminal is `claude plugin eval`, which tests a plugin's eval suite against Claude Code.